# The life of a forked session in the Claude Agent SDK

In the Claude Agent SDK, a *session* is one conversation stored as a transcript file, and a *fork* is a new session made by copying another one's transcript. The Python functions that handle them arrived in `claude-agent-sdk` 0.1.51.

Branching relies on two pieces working together. `fork_session()` creates the copy, and the `resume` option of `ClaudeAgentOptions` lets `query()` continue it. New turns go into the fork alone, so the user can explore an alternative while the original conversation is left untouched. From then on the two sessions are independent, and `list_sessions()` reports each as its own row. In the code below, `fork` is the object that `fork_session()` returned and `DIR` is the project directory:

```python
from claude_agent_sdk import list_sessions

for s in list_sessions(directory=DIR):
    marker = "(fork)" if s.session_id == fork.session_id else "      "
    print(marker, s.session_id[:8], s.custom_title or s.summary[:50])
```

Because forks are listed alongside other sessions, a cleanup loop over the listing catches them too. The following empties a project directory of all its sessions. Every `delete_session()` call is a hard delete of a transcript file, so the loop suits tidying up a demo directory. User-facing interfaces are usually safer hiding sessions with a tag.

```python
from claude_agent_sdk import delete_session

for s in list_sessions(directory=DIR):
    delete_session(s.session_id, directory=DIR)
```

TypeScript developers have the same session management API in `@anthropic-ai/claude-agent-sdk`. The names are written in camelCase there, so `fork_session` becomes `forkSession` and `list_sessions` becomes `listSessions`.